**Steps from Activity Feed event to leaf entry bytes? Short version, please.**

For the Access Transparency transparency log, which is in beta and read through the Compliance API, there are three steps:

1. Pick out the fields that belong to the leaf version, a fixed set per version, using the values exactly as the Activity Feed serves them.
2. Serialize those fields with RFC 8785, the JSON Canonicalization Scheme. Keys are sorted, insignificant whitespace is gone, and strings use minimal escaping. A leaf contains no numbers at all.
3. Prepend the single schema-version byte (`0x01` or `0x02`) to the UTF-8 bytes of that JSON.

The result is the leaf entry.

```python
def leaf_entry(version: int, canonical_json: str) -> bytes:
    return bytes([version]) + canonical_json.encode("utf-8")
```